**What happens to a vague Zoom prompt**

Some developer prompts are unknown to the router or contain too few recognizable keywords to point to a specialized Zoom skill. For these, the routing reference in the partner-built Zoom plugin (anthropics/knowledge-work-plugins) expects a single clarifying question and a route to the general skill. Its error handling expectations put it this way: "Unknown/low-signal prompts route to `zoom-general` with one clarifying question." The destination is therefore `zoom-general`, the same skill the routing starts from.